**Should I alert on `resumed` and `prewarm`?**

*I'm building dashboards from our Claude Code spawn hook logs and sorting reasons into "investigate" and "ignore."*

Both belong under "ignore." In a Claude Code self-hosted environment (public beta on Team and Enterprise plans), these two values of `CLAUDE_RUNNER_SPAWN_REASON` need no follow-up.

`resumed` means a session was paused and now needs a runner again. For example, its runner released it under `--release-idle-session-min`, and later the session received a new message.

`prewarm` marks a pre-warming request, which has no session yet.

Having nothing to check doesn't mean skipping the request: the `spawn-runner` hook should start the runner whatever the value is. The orchestrator must run Claude Code v2.1.318 or later for the hook to receive the variable.